**How many kinds of thing can a server offer?**

A backend developer named Tomás has been asked to connect his team's bug tracker to an AI application. His whiteboard lists a dozen ideas, from report templates to ticket text to a way of closing tickets, and he has no scheme for grouping them.

The Model Context Protocol (MCP) supplies one. Version 2026-07-28 of the MCP specification defines three server primitives, the building blocks that a server provides for adding context to language models:

- **Prompts** are pre-defined templates or instructions that guide model interactions.
- **Resources** are structured data or content that gives the model additional context.
- **Tools** are executable functions for performing actions or retrieving information.

Tomás redraws the board in three columns. Report templates go under Prompts, ticket text goes under Resources, and closing a ticket goes under Tools.